**Q: Is there a separate batch client I need to construct in Anthropic's Rust SDK, or does my existing `client` cover it?**

Your existing client covers it. The Message Batches API, which accepts many Claude requests in one submission, sits under the messages resource. Call `client.messages().batches()` and keep the handle that it returns:

```rust
let batches = client.messages().batches();
let batch = batches.create(requests).await?;
```

That handle has four async methods for the life of a batch. `create` submits a collection of requests. `retrieve` fetches the batch again so that you can see its current status. `results` gives you the outcomes after the batch has ended, and `cancel` cancels it. The last three take the batch's ID, as in `batches.retrieve(&batch.id).await?`, and all four are awaited.